Tomás manages operations for a chain of bakeries and has inherited a budget workbook with a dozen tabs. The summary tab shows `#REF!`, a blank planning template for next year is waiting to be filled in, and his director also wants a fresh model for a new store. He has been clicking from tab to tab for an hour.

Claude for Excel, the add-in for Pro, Max, Team, and Enterprise plans, handles each of these jobs. It works across multi-tab workbooks, identifies and resolves errors along with their root causes, populates existing templates, and generates new spreadsheet models. Tomás can begin by asking, "Find the source of the #REF! error in the summary tab." He can then ask Claude to fill in the planning template and describe the new store model in ordinary language.